**Less reasoning for simple chores**

Ben writes technical manuals in Markdown and uses Claude in VS Code for small chores such as fixing headings and renaming links. He doesn't need long deliberation for these jobs and wants a way to switch it off.

The feature involved is extended thinking, which lets Claude spend more time reasoning through complex problems. In the Claude Code VS Code extension, its control is in the command menu: Ben types `/` in the prompt box at the bottom of the chat panel and turns off the **Thinking** switch.

Extended thinking can be turned off only on models that allow it, so this depends on the model that Ben has selected. The current model's name appears at the bottom of the prompt box.